**Q: I review forecasts for a living and I worry about what gets lost in trimming. What does the Clinical Trial Forecast skill protect when it condenses a report part?**

A: The first cutting step in the skill's `condense_part.md` prompt, published in Anthropic's anthropics/life-sciences repository, lists what Claude must keep "untouched in substance":

- the headline numbers with their intervals;
- every table and figure that grounds a load-bearing step, meaning a step whose parameters top the ranking of where the forecast's uncertainty sits;
- the "Anchored on / Model choice / Why not / Swing" bullets for those steps;
- the closing "What the model says" bullets, if the part has them;
- every equation in an appendix.

Merging, deleting and compressing come after this step in the prompt's ordered list.